`response.Enumerate()` applies to streaming Claude API calls that the Anthropic C# SDK makes through `WithRawResponse`, the prefix that exposes status, headers and raw body. The method deserializes the response to an `IAsyncEnumerable`, which C# consumes with `await foreach`. Assuming an `AnthropicClient` named `client` and request `parameters`:

```csharp
using System;

var response = await client.WithRawResponse.Messages.CreateStreaming(parameters);
await foreach (var item in response.Enumerate())
{
    Console.WriteLine(item);
}
```